# Reading conversations and building evals from Claude traces

Finding out why an agent run failed or dragged, reading a whole conversation, or turning real traces into evals all draw on the model's prompts and responses. OpenTelemetry spans from the Claude API and the Anthropic SDK omit that text by default. To add it while keeping all the metadata (identifiers, timing, status, token counts), switch the destination or SDK client to the mode with the most visibility. It is named Full content, and the SDK value for it is `content`.